**Q: I set the `compaction` parameter on a request with `thread` and got a 400. How do people shrink a long conversation here?**

They summarize it themselves and start a new thread. A message thread (Messages API beta, header `message-threads-2026-08-12` on every request) is append-only, so its earlier turns can't be replaced with a summary, and compaction on demand isn't available with threads.

Write the summary in your own code. Send it as an ordinary message in a new create request, and include `system` and `tools` again, as on any first request:

```json
"messages": [{"role": "user", "content": "<your summary>"}],
"thread": {"type": "create"}
```

The API stores the new thread under that response's `id`, and your next continue request points to it.